**Anthropic's point of contact for authorities and regulators**

Anthropic, the company that makes Claude, maintains a designated point of contact for government authorities and regulators. The contact is an email address, and a government authority or regulator can use it to reach Anthropic directly. The address is published in the Claude Help Center article titled "Point of Contact for Authorities and Regulators."

The channel has a narrow scope. Anthropic reserves the address for three purposes:

1. Government authorities and regulators who are seeking a point of contact at Anthropic.
2. Official requests for information or documentation.
3. Governmental submissions to remove content.

The first purpose covers an authority that needs to know where to address Anthropic at all. The second covers the case in which the authority already knows what it wants: when a regulator or government body formally asks Anthropic to supply information or documents, it sends that official request to this same email address. The third covers a government's submission asking Anthropic to take content down.

Because the address is reserved, it is not a general inbox. An inquiry that does not come from a government authority or regulator should not be sent there. Anthropic directs other types of inquiries to separate mechanisms, so a person who uses Claude and writes in a private capacity should use those mechanisms instead of the email address meant for authorities and regulators.